**Q: We're a Python shop adding Claude Platform Linked billing (beta). What does the call to make the customer's record look like, and where do I find its ID?**

That record is called a user profile, and the Anthropic Python SDK creates it with `client.user_profiles.create`. Pass the customer's name, and put your own customer ID under `reference_id` inside `external_user_details`:

```python
client = anthropic.Anthropic()

profile = client.user_profiles.create(
    name="Example Customer Inc.",
    external_user_details={"reference_id": "cust_2abc3def"},
)

print(profile.id)
```

The response holds the profile's `id`, read here as `profile.id`, with a value such as `uprof_01HV9Z`. Save it with the customer's record, since the approval request and later billed requests identify the customer by this ID.